**Glossary: Humach's mAI Pilot platform**

**mAI Pilot.** The platform of Humach, a customer experience (CX) solutions provider. Its five AI functions, defined below, are powered by Claude in Amazon Bedrock.

**CLM framework.** A Custom Language Model framework that Humach developed with Innovative Solutions. It serves both Humach-specific and customer-specific interactions, runs on Claude in Amazon Bedrock, and integrates the AI functions into mAI Pilot.

The five functions are:

1. **Digital Voice Agent.** This function lets customers interact in natural language through voice channels.
2. **Live Agent Assistance.** During a customer interaction, it supports the human agent by summarizing information and supplying relevant knowledge.
3. **Custom Language Models (CLMs).** These process and index client-specific content. The output is a set of tailored knowledge bases, which serve digital agents and human agents alike.
4. **Sentiment Analysis.** Customer interactions are analyzed for insights on sentiment and satisfaction.
5. **Content Classification.** Large volumes of customer and business data are categorized and organized so that they can be retrieved and analyzed easily.

The first two functions differ in whom they address. The Digital Voice Agent deals with the customer by voice, while Live Agent Assistance helps the person who is serving the customer. Sentiment Analysis and Content Classification differ in what they work on: the former examines interactions, and the latter sorts customer and business data. According to the Claude customer case study on Humach, the combined solution lets Humach offer a fully integrated, AI-powered CX platform without relying on multiple vendors or technologies.